With Linked billing, a beta feature of Claude Platform available on the Claude API, the customers of a product pay for the Claude usage that happens inside it, and they pay through their own Claude organization. The developer has one job to finish first: setting the product up as an OAuth app in the Claude Console. That setup is done once, and no customer can link until it has been done.